After an editor publishes a new post, the public site keeps showing the old version, and images in one component fail to appear. The freelance developer who inherited this site knows that it pulls its content from Agility CMS, and she needs help with the code that displays it.

In the Agility CMS plugin for Claude, the `build-frontend` skill handles this side of the work. It builds or fixes a website front end that reads content from Agility CMS. Its listed topics include fetching content and pages; rendering components, linked lists, images and rich text; and caching and revalidation on publish. The stale post points to caching and revalidation on publish, and the missing pictures fall under rendering images. She can bring both problems to Claude with the plugin connected. The same skill applies if she later builds a new front end from scratch.